**`elicitation/create` and `roots/list` in `inputRequests`**

`elicitation/create` and `roots/list` are methods that a Model Context Protocol (MCP) server can place in a task's `inputRequests`, the object Claude Code reads when the task's status is `input_required`. `elicitation/create` reaches a person in interactive Claude Code terminal sessions. `roots/list` is served outside the cloud, and a server shouldn't depend on it in cloud sessions and claude.ai chats. When Claude Code can't serve a request, it asks the server to cancel the task.